Sofia's shopping list renders in Claude as an MCP App, and she bundles its script. She wants a complete, minimal example that lets Claude add an entry to the list on screen.

She needs an app tool registered with `app.registerTool` from the MCP Apps SDK, with zod describing the input. After adding `<ul id="items"></ul>` to the HTML of the view (one rendered instance of the app's UI), she uses this TypeScript:

```ts
import { App } from "@modelcontextprotocol/ext-apps";
import { z } from "zod";

const app = new App({ name: "Shopping list", version: "1.0.0" });

app.registerTool(
  "add_item",
  {
    title: "Add item",
    description: "Add an item to the shopping list that is open in this view.",
    inputSchema: z.object({ name: z.string().describe("The item to add") })
  },
  async ({ name }) => {
    const item = document.createElement("li");
    item.textContent = name;
    document.querySelector("#items")?.append(item);
    return { content: [{ type: "text", text: "Added " + name + "." }] };
  }
);

await app.connect();
```

The call takes the tool name, a definition and a callback that updates the page and returns text. It requires `@modelcontextprotocol/ext-apps` 1.7.0 or later and a schema library such as zod 4.2 or later. App tools aren't available in every organization or conversation.